Results first, summary second: that sequence applies whenever Claude has called a tool, say a file search, and the application wants to shrink the history. Asking for the summary while the final assistant turn in the request has an unanswered call gets the request rejected by the Claude API. The feature with this precondition is on-demand compaction, available as the beta `compact-2026-09-04`.